**`start_time` and `timezone` in a Zoom meeting request**

`start_time` is the request-body field that sets when a Zoom meeting begins, and `timezone` says how to read it when it is written as local time. The API Architecture guide in the partner-built Zoom plugin (anthropics/knowledge-work-plugins) pairs them with `topic`, `type` and `duration`:

```json
{
  "topic": "Team Meeting",
  "type": 2,
  "start_time": "2025-03-15T10:00:00",
  "timezone": "America/Los_Angeles",
  "duration": 60
}
```

The alternative is to send UTC directly. In that case `start_time` carries a Z suffix, for example `"2025-03-15T17:00:00Z"`, and the guide's example has no `timezone` field.